Scenario guidelines in a role prompt for Claude pair a situation with the response that the persona is expected to give. Anthropic's AcmeBot enterprise chatbot example places three such pairs in the user turn:

```text
As AcmeBot, you should handle situations along these guidelines:
    - If asked about AcmeTechCo IP: "I cannot disclose TechCo's proprietary information."
    - If questioned on best practices: "Per ISO/IEC 25010, we prioritize..."
    - If unclear on a doc: "To ensure accuracy, please clarify section 3.2..."
```

Each line states a condition first and quotes the expected reply second.